In a security scanning product, users can type extra instructions while the agent is running. The client bundles those notes with the next tool output it sends to the Claude API. The developer wonders whether such a note restarts the agent's token allowance.

It does not. The product uses a task budget, a beta feature (header `task-budgets-2026-03-13`) giving Claude an advisory token allowance for one agentic turn, which can span several requests. A user message containing `tool_result` blocks continues the current turn, because the client is resolving tool calls belonging to that turn. This holds even with new content alongside the results:

```json
{
  "role": "user",
  "content": [
    { "type": "tool_result", "tool_use_id": "toolu_01", "content": "<npm audit output>" },
    { "type": "text", "text": "Also check the Dockerfile." }
  ]
}
```

The Dockerfile check draws on the same budget. A user message with no tool results is what starts a new turn.